### Nothing to approve: just run the tool and report

A custom tool call that Claude Managed Agents has already cleared skips the approval step. The Python client passes the call's `event.name` and `event.input` to its own tool function, wraps the returned string in a text block, and posts a single event. Such calls are recognized by `evaluated_permission == "allow"` on the `agent.custom_tool_use` event, and the reply is a `user.custom_tool_result`. Here `call_tool` stands for the developer's implementation.

```python
if event.type == "agent.custom_tool_use" and event.evaluated_permission == "allow":
    output = call_tool(event.name, event.input)
    client.beta.sessions.events.send(
        session.id,
        events=[{
            "type": "user.custom_tool_result",
            "custom_tool_use_id": event.id,
            "content": [{"type": "text", "text": output}],
        }],
    )
```